If the skills an agent needs are already committed to a codebase on GitHub, Claude Managed Agents can take them from there, and an upload is not the only route. Discovery happens at session start and looks at the root `.claude/skills` directory. Managed Agents refers to this alternative to uploading as skills from a GitHub repository.